`allow_package_managers`, set to `true` in a Claude Managed Agents (beta) cloud environment with `limited` networking, opens code hosting and container hosts among others. For code hosting, the sandbox can reach `github.com`, `api.github.com`, `codeload.github.com`, `raw.githubusercontent.com`, `objects.githubusercontent.com`, `release-assets.githubusercontent.com`, `gitlab.com` and `bitbucket.org`. For containers, it can reach `registry-1.docker.io`, `auth.docker.io`, `production.cloudflare.docker.com`, `download.docker.com` and `ghcr.io`. These hosts add to those in `allowed_hosts`, and Anthropic can change the list.